**Server names taken from `mcpServers` keys**

Each key in an `mcpServers` JSON block labels one MCP (Model Context Protocol) server entry. When you bring a block from another MCP client into Claude Code, that key serves as the server name. An entry keyed `example` is added this way:

```bash
claude mcp add-json example '{"command":"npx","args":["-y","<MCP_SERVER_PACKAGE>"]}'
```

One exception applies. If the key includes any character other than letters, numbers, hyphens, and underscores, choose your own server name built from only those characters and use it in the command.